**Can Claude Tag post a recurring status update? What kinds of reports work?**

It can, through a routine, which is a task that Claude runs on a schedule and posts to the channel without being mentioned each time. Weekly or daily reports are one type of Claude Tag routine. Three examples are a status digest, a summary of the decisions that were made, and a list of what is blocked or waiting. To start one, send @Claude a single message that says what to read, what to post, the day and time, and the format, for instance a Friday summary of the week's decisions in the channel.